**Does a 409 from the Claude API's Archive Workspace endpoint mean nothing was archived?**

*So I archived a Workspace and got HTTP 409 with `storage_attached_during_archive`. I take it the archive was rejected and the Workspace is still active?*

That reading is mistaken. When the Claude API's Archive Workspace endpoint returns HTTP 409 with `storage_attached_during_archive` in `error.details.error_code`, the Workspace was archived. The problem is that External Storage was attached to the Workspace while the archive was happening, and it remains attached.

To detach the storage, archive the same Workspace a second time:

```
POST /v1/organizations/workspaces/{workspace_id}/archive
```

The condition is who makes that repeat call: the caller needs the `data-controls:external-storage:attach` permission. If your credentials lack it, have a caller that holds the permission send the request.